**Making "done" unambiguous for performance and coverage work**

A performance or coverage task needs a clear finish line, and a number provides one. Tell Claude Code what is being measured and what value it has to reach. In `get the bundle size under 200KB and show me what you removed`, the work counts as finished once the bundle is below 200KB. Giving a metric together with a threshold in this way is the pattern that the Claude Code prompt library titles "State the measurable target."